Is the spreadsheet ability called "excel", "xls" or something else? A developer adding rent-roll exports to a property-management dashboard has been guessing at the name from memory and wants to confirm it before writing the export request.

Claude Platform answers this directly through the Skills API. Agent Skills are packaged expertise that extends what Claude can do, such as creating documents, and the Skills API reports which ones are available. Filtering by `source="anthropic"` returns the Skills that Anthropic manages. In the Python SDK, with `client` already set up:

```python
skills = client.skills.list(source="anthropic")
```

Four Skills come back: `pptx`, `xlsx`, `docx`, and `pdf`. The dashboard's spreadsheet export needs `xlsx`, the Excel Skill. Running the check first means the developer copies a real identifier instead of a guess.